**Q: What goes inside the Claude Code plugin hint tag, and can I skip any of it?**

Nothing can be skipped. The `<claude-code-hint />` tag, which a CLI writes to stderr to recommend its official-marketplace plugin, has three required attributes:

- `v` is the protocol version, and `1` is the only supported value.
- `type` is the hint kind, and `plugin` is the only supported value.
- `value` is the plugin identifier, written as `name@marketplace`.

A complete tag looks like this:

```text
<claude-code-hint v="1" type="plugin" value="example-cli@claude-plugins-official" />
```

Double quotes around values are optional. If you leave a value unquoted, it can't contain whitespace. The whole tag must also be on a line of its own.